**One request: `auto` permissions, no web access tools, Linear hooked up. Possible on a session I've already created?**

Yes, provided the Claude Managed Agents session is `idle`. In the Python SDK:

```python
client.beta.sessions.update(
    session.id,
    agent={
        "tools": [
            {
                "type": "agent_toolset_20260401",
                "default_config": {"permission_policy": {"type": "auto"}},
                "configs": [
                    {"name": "web_fetch", "enabled": False},
                    {"name": "web_search", "enabled": False},
                ],
            },
            {"type": "mcp_toolset", "mcp_server_name": "linear"},
        ],
        "mcp_servers": [{"type": "url", "name": "linear", "url": "https://mcp.linear.app/sse"}],
    },
)
```

The `default_config` sets the `auto` permission policy, and `configs` disables `web_fetch` and `web_search`. The `mcp_toolset` entry names the `linear` server that `mcp_servers` defines. Both arrays are full replacements, so add any other tools and servers that the session should keep. The change applies to this session only.